**The tool finished, but the request reporting it returned a 5xx**

A client completes a tool and tries to report the output, and the server responds with a 5xx status. Giving up could leave the call open, since a call in a Claude Managed Agents (beta) async tools session waits for as long as it lacks a result. The same holds after a 429 or a network error. Should the first attempt have succeeded after all, the extra copy changes nothing about the call. The fix is to resend the result.